As a latency lever for the Claude API, agent-loop efficiency works on how a multi-turn agent spends its model calls. It has two aims: finish the task in fewer calls, and let calls overlap in time. The reasoning is that time to first token (TTFT), the wait before a response's first token arrives, is paid separately by every call. For that reason the call count is often the dominant term in such an agent's total latency.